**Claude Code re-explores my project every session. Can I just hand it the map?**

*It keeps reading file after file to work out how the repo is laid out, and I'm paying for that each time.*

Write a skill for it. In Claude Code, a skill can supply domain knowledge so that Claude doesn't have to explore to get it. A skill named "codebase-overview", for example, could describe your project's architecture, its key directories, and its naming conventions.

When Claude invokes that skill, the context arrives immediately, and the tokens it would have spent reading multiple files to understand the structure are saved. Skills load on demand, only when invoked, so the overview stays out of your base context the rest of the time.